**Whether Smart Reports can identify the member behind a session**

Reports on how an organization uses Claude, called Smart Reports, may show which member ran a session if "Allow attribution to individual org members" is on. Switching that off does not guarantee that no name appears in a report. Since attribution also covers earlier reports, it can stay true after Smart Reports are turned off. The Claude Compliance API (`GET /v1/compliance/organizations/{organization_id}/settings`) reports the feature as `smart_reports_enabled` and attribution as `smart_reports_attribution_enabled`. A missing attribution entry should not be read as off, because a key created outside the requested organization may not receive it.